Both ways of retrying a cut-off Claude API response carry a cost. Sending it again under the same per-response cap, `max_tokens`, fails again for most capped attempts. Sending it under a larger cap means the bill includes the abandoned first attempt too. For that reason retries rarely help, and an application should count the response as failed whenever it comes back with `stop_reason: max_tokens`.